Where does a diagram go after it has been made from a conversation with Claude, and can teammates keep working on it? For one Claude marketplace plugin, the listing answers that all created content is stored in the user's Whimsical workspace, in which the user and their team can go on editing and collaborating. This is how the Whimsical plugin for Claude handles its output.